**Where do I attach my own key to an Enterprise Frontier Safeguards workspace, and can I detach it if it causes trouble?**

On Claude Platform on AWS, go to the workspace's Data retention page in the Claude Console and choose the key under **Encryption key**. It becomes selectable after you've created it as a customer-managed key in AWS KMS and registered it with Anthropic. The workspace's data is then encrypted with your key.

Detaching isn't possible, because attaching a key is permanent. A key also switches off some features, so read up on the limitations of customer-managed keys and what changes with one before you save. Enterprise Frontier Safeguards (EFS, in beta) doesn't require the key; without it, the workspace uses an Anthropic-managed key.